A privacy counsel joining a legal team wants to know which AI rules are most likely to have changed since a language model finished training, so she knows where to double-check its answers. Anthropic's AI Governance plugin (ai-governance-legal), in the GitHub repository anthropics/claude-for-legal, includes a reference file for this: `references/currency-watch.md`, titled "AI Governance Currency Watch" and last verified on 2026-05-10.

Its premise is that "AI law moves faster than model training data." The file lists the areas most likely to have moved: US state AI laws, EU AI Act implementation and US federal developments. It tells readers to verify any effective date, threshold or obligation against a current source before relying on it. She can treat the listed areas as her priorities and confirm each entry before putting it in a memo.